**Q: The original quote was already approved. Who signs off on the second version, if anyone?**

A: The estimator does. In the `quote-build` skill of Anthropic's Claude for Manufacturing plugin, every revision goes through the gate, the release step that a customer-facing document passes before it goes out. The skill treats a revision as a customer-facing document like any other: it is drafted, shown with its diff (what changed from the prior revision), and released by the estimator. Approval of an earlier version does not carry over. In the skill's words, "Nothing goes out because it is the second version of something already approved."